**Q: Some of the text I send to Claude seems to cost more than other text, and I can't predict which. Where can I learn to estimate this?**

Go to "Tokens: why some inputs cost more than others" on Claude Academy. It is in "Going deeper," the third part of the "How AI works" collection. Tokens are the unit in which Claude usage is measured, for usage bills as well as rate limits. The resource teaches what a token is, how to predict how many tokens a piece of text will use, and how tokens encode meaning. The prediction skill is the one that answers your estimating problem.